**Can Claude draw something in the middle of a chat answer, or is it text only?**

*I'm new to Claude and keep getting stuck on ideas that involve motion, like orbits. Paragraphs don't help me much. Is there anything beyond words?*

There is. Claude can build a visual inline, as part of its answer in a chat. That might be a diagram, a chart, or something interactive. It is made for the specific question you asked, and Claude weaves it into the explanation around it. The feature is useful when a concept has moving parts that text can't show, and orbits fit that description well. A student who asks why a planet speeds up near the sun can get an animated trade-off to run themselves.